**Welcome note for a teammate who has just received Claude Viewer**

You now hold `roles/claude.viewer` on our Google Cloud project for Claude Models on Google Cloud (Anthropic managed). Google Cloud IAM ties each API route to one permission and answers HTTP 403 when you lack it. Viewer bundles the read-only `get` and `list` permissions on workspace resources, and this note covers what that reaches.

*Memory stores.* `GET /v1/memory_stores` shows the stores, and it is the single route behind `memoryStores.list`. Looking inside a store, at `GET /v1/memory_stores/{memory_store_id}/memories` or `GET /v1/memory_stores/{memory_store_id}/memory_versions`, is checked against `memoryStores.get`. You have both permissions, as do the User and Admin roles, so memories and their version history are open to you.

*Deployments.* Run records at `GET /v1/deployment_runs` and `GET /v1/deployment_runs/{deployment_run_id}` fall under `deployments.get`, which you hold. Starting a run is different: `POST /v1/deployments/{deployment_id}/run` requires `deployments.run`, so ask someone with User or Admin.

*Dreams.* This feature is a research preview, and access has to be requested. Where it is available, your permissions are `dreams.get` and `dreams.list`. Creating, canceling and archiving a dream (`dreams.create`, `dreams.cancel`, `dreams.archive`) belong to User and Admin.

*Reads you don't have.* Eight permissions end in `get` or `list` yet are missing from Viewer:

- `externalKeys.get` and `externalKeys.list`
- `complianceReviewCases.get` and `complianceReviewCases.list`
- `complianceReviewNotices.list` and `complianceReviewItems.get`
- `usageAnalytics.list` and `costAnalytics.list`

Moving you up to `roles/claude.user` would not add them. Of the three predefined roles, `roles/claude.admin` alone carries these eight.